An app-protection policy for Claude for Intune, the managed version of Claude for iOS for Enterprise plan organizations that use Microsoft Intune, is built in the Microsoft Intune admin center. The admin selects "Apps" in the left navigation panel, chooses "Protection" under Manage apps, clicks "+ Create," and picks "iOS/iPadOS." The Basics tab takes a Name. In the Apps tab, "Target policy to" is set to "Selected apps." Later in the same flow, the admin configures the Data protection, Access requirements and Conditional launch settings as the organization needs.